**Yes and No with a comment in Claude Code**

**Yes** and **No** on a Claude Code permission prompt deliver an attached comment in different ways. With **Yes**, Claude Code runs the action first and passes your comment to Claude after the result. With **No**, the comment reaches Claude as the reason for the denial, and Claude continues working. Choosing **No** with no comment has another effect: on a prompt from the main conversation, Claude Code stops the turn.